The maintainer of an open-source charting library stares at an empty file, unsure what to tell Claude Code about the project first. The file is CLAUDE.md, the configuration file that Claude automatically incorporates into every conversation. Anthropic's guide of November 25, 2025 recommends starting simple, with basic project structure and build documentation, and then expanding based on actual friction points in the workflow. For the maintainer, a first version could list the key directories and the commands that build the library. She would add more only when a real snag turns up in daily work. The guide describes the purpose this way: CLAUDE.md files turn Claude Code from a general-purpose assistant into a tool configured specifically for a codebase.